An organization that restricts no Google services can allow the Claude Console for Claude Models on Google Cloud (Anthropic managed) with access to unrestricted services alone, which is the **Limited** option under **Access to Google data** in the Google Admin console. The last resort, for when both **Limited** and **Specific Google data** are unusable, reaches restricted and unrestricted services alike. The Console requests only `openid`, `email`, and `https://www.googleapis.com/auth/claude.api`, but this option doesn't hold it to them. Its name is **Trusted**.